Members of a birdwatching society have logged fifteen years of free-form field notes, and a volunteer wants Claude to pull species, place and date out of each one. His script sends the notes one by one and waits for each reply, although nobody needs the results today.

Work like this suits the Message Batches API in the Claude API, which processes large batches of messages asynchronously: the notes are submitted together and the results are collected later. It was offered at 50 percent of the standard API cost.

The Message Batches API opened in beta on October 8, 2024. As of December 17, 2024, it no longer required a beta header. The volunteer can therefore package one message per field note into batches without any beta opt-in, and keep ordinary requests for the society's live chat.